**Q: My extractor returns an inner object instead of the full JSON that Claude Sonnet 5.5 wrote after its explanation. What's the right scan logic?**

Skip past each value once it parses. Read only `text` blocks and attempt a parse at each `{` or `[`. On success, resume at that value's end so nested values aren't counted separately. Keep the last value. If the answer is several values in a row, keep the last run separated only by spaces, commas or line breaks. In Python:

```python
import json

def last_run(text):
    decoder = json.JSONDecoder()
    run, i, prev_end = [], 0, 0
    while i < len(text):
        if text[i] in "{[":
            try:
                value, end = decoder.raw_decode(text, i)
            except json.JSONDecodeError:
                i += 1
                continue
            if text[prev_end:i].strip(" ,\r\n"):
                run = []
            run.append(value)
            prev_end = i = end
        else:
            i += 1
    return run
```

For a single answer, use the final item. Reject `"max_tokens"` stops first.